`pptxgenjs`, the npm library that Anthropic's `pptx` skill (in the anthropics/skills repository) uses to create new decks, emits chart XML that PowerPoint refuses to open, according to that skill. Other tools accept the same files: python-pptx opens them, LibreOffice renders them and the XSD schema passes them. Each failure reported by the skill's validator names its fix, which Claude should apply in the generator before rebuilding.

```bash
python scripts/office/validate.py output.pptx
```